Pre-warming the Claude prompt cache, done with a `max_tokens: 0` request, pays a cache-write charge now in exchange for lower time to first token (TTFT) on the next real request. It is worth doing when three conditions all hold. First-request latency is visible to users, as in chat, voice or interactive apps and not background jobs. The shared prefix is large enough that a cold write is noticeably slow. A moment exists before traffic to send it: app startup, worker boot, post-deploy, or the start of a scheduled window.